**The server-side tool loop in SEP-1577**

The server-side tool loop is what tool calling in sampling requires under SEP-1577, a Model Context Protocol (MCP) proposal created on 2025-09-30. It has three steps. First, a `sampling/createMessage` response may contain tool calls. Second, the MCP server calls those tools by itself. Third, the server sends `sampling/createMessage` again, this time injecting the tool results. SEP-1577 preserves the design as accepted, while the current MCP specification holds the authoritative requirements.